Keep-tail compaction (beta, Claude API) is a variation on the ordinary on-demand compaction loop, where an application periodically asks the API to summarize its conversation and continues from the returned compaction block. The variation differs in two places. First, the compaction request holds only the older messages instead of the whole history. Second, the recent turns are sent after the block. The check that `stop_reason` equals `"compaction"`, the rules for continuing from the summary, and all requests after the swap work as in the ordinary loop.